A marketing operations lead is writing a short guide for colleagues who will pull DoubleVerify (DV) data through Claude. He wants to explain what has to happen first in a session, before any data is requested.

The answer lies in dv-reporting, one of three skills in the DoubleVerify plugin for Claude (marked Beta). Its description calls it "the required entry point for all DV Pinnacle data access on this surface." The instruction about order is emphatic: the skill "MUST be loaded before calling any DV MCP tool," meaning any of DoubleVerify's MCP tools. It adds that if DV MCP tools are present in the session, this skill is to be loaded first. His guide can state the sequence in one line: dv-reporting loads first, and calls to DV MCP tools come after it.